**Which definition wins when a Claude Code plugin repeats an MCP server name**

If two of a Claude Code plugin's configs both define an MCP server called `deploy-api`, the one loaded last is the one that remains. Consider this manifest value:

```json
"mcpServers": [
  "./mcp/servers.json",
  { "deploy-api": { "command": "node", "args": ["${CLAUDE_PLUGIN_ROOT}/server.js"] } }
]
```

The inline `deploy-api` overrides any `deploy-api` in `./mcp/servers.json`, since it comes second. Both entries also override a same-named server from the file that Claude Code loads before anything in `mcpServers`, which is `.mcp.json` at the plugin root.